**Q: Which clouds can the Claude Code GitHub Action run through, and how do I pick one?**

Three providers are supported as alternatives to the default Claude API: Amazon Bedrock, Google Cloud's Agent Platform, and Microsoft Foundry. Pick the one where your organization already has access to Claude models. A team that has been granted Claude models on Amazon Bedrock, for example, uses Bedrock for the action as well. The setup steps for the three differ only in the cloud-side configuration, meaning the identity resources you create so that your cloud trusts the workflow's OpenID Connect (OIDC) token. On the workflow side, one input on the `anthropics/claude-code-action` step tells the action which provider to use.